**Why Claude described an image instead of solving anything**

A reply that only describes a picture can mean that Claude was never asked a question. That happened in "Best practices for using vision with Claude," the Claude Cookbook notebook of May 8, 2024, whose code names `claude-opus-5-5`. Claude reported a black circle outline on a white background with a horizontal line inside, since neither the message nor the image posed a question. Adding a question to the image got an answer on the next try. The request itself was valid: a user message may consist of an image block alone.